**A channel missing from Channels Claude isn't in**

An admin searching Claude Tag's **Channels** tab may find that a Slack channel is absent from **Channels Claude isn't in**, even though Claude hasn't joined it. That list covers public channels without a page, where settings can be prepared in advance. The fix for the missing channel happens in Slack: add Claude to it, and its page then appears on the **Channels** tab. This is the setup path for private channels.